**The first caller of the morning waits longest**

Oluwaseun runs a voice agent for a hardware store. Its long product catalog is cached, but the first caller after opening always hears a pause while the model reads it all.

Pre-warming the Claude API prompt cache moves that cost off the caller's path. At startup, or on a timer inside the cache's lifetime (five minutes by default), he sends the shared prefix with an explicit breakpoint on its last block and `max_tokens: 0`, so the model writes nothing. The request must match real traffic's model, thinking configuration and effort, held here in `settings`. A `max_tokens=0` request can't stream, so the Claude Cookbook (November 2, 2026) sent it with `messages.create` in Python:

```python
request = settings | {
    "max_tokens": 0,
    "system": [{"type": "text", "text": catalog, "cache_control": {"type": "ephemeral"}}],
    "messages": [{"role": "user", "content": "warmup"}],
}
client.messages.create(**request)
```